After a Claude Enterprise organization adds a User to an RBAC Group through the Claude API, the response describes the new membership. It carries `user_id` and `email` for the User, `rbac_group_id` for the group, `created_at` for the time of the addition, and `type` for the object type. Those five fields make up the `RBACGroupMember` object, the return value of Add RBAC Group Member in the Enterprise-only RBAC Groups API.